To give a Claude Tag Bundle a secret for an outside service through the Claude API, send a POST to that Bundle's `credentials` collection. You pick the Bundle by placing its identifier, which begins with `capp_`, in the URL as the `bundle_id` path parameter. With the identifier stored in a `BUNDLE_ID` shell variable, the full address is:

```
https://api.anthropic.com/v1/organizations/claude_tag/bundles/$BUNDLE_ID/credentials
```

This beta operation is named Create Bundle Credential.